Marisol runs a two-person landscaping company and spends most daylight hours on job sites with her phone in the truck. She wants to pass chores to something in the morning and have them move forward while she is out planting, without anything important happening behind her back.

Claude Duet, a proactive agent from Anthropic, is built around that arrangement. It is offered as a research preview, and users hand work off to it through messages. Proactive here means that it comes to the user instead of waiting for a chat to be opened. Claude Duet takes on tasks of all sizes and keeps working while the user is away, so Marisol's absence does not pause the job. When a step matters, it waits for her ok. To use it, she would tell it in a message what she needs and then respond when it asks for a decision.